**Same prompt, but input tokens went up after I set `output_config.format`. Why?**

An extra system prompt accounts for it. When you use structured outputs on the Claude API, here by sending a JSON schema in `output_config.format`, Claude automatically receives an additional system prompt that explains the output format. You don't write that prompt yourself, but it counts as input, which raises the input token count slightly.

Those tokens aren't free. The added prompt costs tokens the same way any other system prompt does, so include a small increase in input tokens when you estimate what a structured outputs request will cost compared with the same prompt sent without a schema.